Sensor gateways on a fish farm drop offline often, so the developer of its monitoring assistant wants her own error handling around each reading Claude requests. The SDK Tool Runner suits most applications, but direct control like this is what the manual pattern for parallel tool use is for.

In the Python SDK, `response` below is Claude's reply to `messages` and `tools`, and `run_tool` is her own function:

```python
tool_uses = [block for block in response.content if block.type == "tool_use"]

tool_results = []
for tool_use in tool_uses:
    result = run_tool(tool_use.name, tool_use.input)
    tool_results.append(
        {"type": "tool_result", "tool_use_id": tool_use.id, "content": result}
    )

messages.extend(
    [
        {"role": "assistant", "content": response.content},
        {"role": "user", "content": tool_results},
    ]
)

final_response = client.messages.create(
    model="claude-opus-5-6", max_tokens=1024, messages=messages, tools=tools
)
```

The assistant turn is appended as `response.content`, followed by one user message carrying every result. The second request passes the same `tools` and returns the final response.